A newsroom's PHP publishing tool uses Claude to tidy article drafts. Editors revise the assistant's instructions now and then, and the developer wants the nightly job to name the exact revision it runs with.

Agents in Claude Managed Agents (beta) are reusable, versioned objects holding the model, system prompt and tools. With the Anthropic PHP SDK, a session (one run) can reference its agent in either of these ways when calling `$client->beta->sessions->create`:

```php
// By ID
agent: $agent->id,

// Typed, with a version
agent: BetaManagedAgentsAgentParams::with(id: $agent->id, version: $agent->version),
```

The first form passes only the ID. The second, typed form also specifies the agent version, which suits the nightly job: the developer stores the version alongside the ID and supplies both. The `::with()` call is written for PHP SDK 1.0.0 or later, since earlier versions require a `type:` argument on most `::with()` calls.